"Hiding what wasn't tried" and padding the list are a pair of failure modes in reporting latency optimization work on the Claude API. The first leaves out the fact that some options were never tested. The second fills the report with items that don't matter to the choice at hand. Both are avoided the same way: the report covers the handful of things that bear on the decision and says plainly what is untested. A report that measured caching but never tried streaming, for example, states that streaming is untested when streaming bears on the decision.